**Do advisor consultations use up my child thread allowance?**

*My coordinator already delegates to lots of subagents. Each advisor consultation spawns a thread, so should I reserve some of the 25 slots for it?*

There's no need to reserve any. In a Claude Managed Agents (beta) multiagent session, advisor threads are exempt from the 25-child-thread limit. An advisor is the model that the session's primary thread can consult mid-turn for strategic guidance, and each consultation runs as a platform-spawned thread named `anthropic.advisor` that terminates itself when done. Those threads show up in the session's thread list with the primary thread as their parent, but they don't count toward the 25, so you can plan your subagent delegation without subtracting consultations.